**My understanding is that the Sentry plugin for Claude Code does more than fetch errors, and that it also helps work out causes and what to fix first. Have I got that right?**

That matches what its marketplace listing says. According to the listing on claude.com, the Sentry plugin for Claude Code offers automatic pattern detection across error types, and it offers root cause investigation that comes with actionable fix suggestions. On the question of what to tackle first, the listing states that the plugin quantifies user impact and prioritizes issues by severity. Those features cover both parts of your question: finding why an error happens, and deciding which issue gets attention first.